A solo litigator has little time to clear close calls on withheld documents, and a bare "please check" note would send him back to read each one from the start. The privilege-log-review skill in Anthropic's claude-for-legal litigation-legal plugin puts more into each ⚠️ flag, its mark for an uncertain entry whose privilege designation is kept. Every flag records the specific open question that the attorney must answer and the evidence cutting each way. The stated aim is that the attorney can decide without re-reading the document cold.

In the output, flagged entries use this table:

```markdown
| Entry | Bates | Issue | Evidence for priv | Evidence against | Question |
|---|---|---|---|---|---|
| [N] | [range] | [what's subjective] | [one line] | [one line] | [the specific call to make] |
```

The decision on each row remains his.